**What is stored outside Azure under the Hosted on Azure option**

Not everything from a Hosted on Azure deployment of Claude in Microsoft Foundry, including one used by Claude Desktop on 3P (third-party provider mode), stays on Azure. Usage and billing data, identifiers, and safety classifier scores are examples of what is kept outside Azure on Anthropic's systems. None of it includes prompts or completions. This category is called operational data.